**Q: A teammate invited several partners to our Claude artifact and then left the company. I figured all those partners got cut off automatically. Right?**

Only the ones who hadn't accepted yet. When the person who sent an email invitation leaves your organization or loses edit access, their pending invitations stop working. Partners who already accepted keep their access until someone removes them, which is done in the artifact's Share menu. Switching the artifact to "Only people invited" won't drop them either, because invited people keep access under that setting. Deleting the artifact is the action that makes everyone invited lose access. Email invitations to Claude artifacts are in beta on Pro, Max, Ultra, Team, and Enterprise plans.